An engineer is deploying a bot that uses Claude to sort incoming bug reports for an open-source database project. He wants the bot's credential to act as a service account rather than as himself. In the Claude Console's **Create key** dialog, though, he can't choose one, and he suspects a browser glitch.

The cause is his role: he isn't an organization admin. When creating a Developer API key (the secret that lets code call the Claude API), the **Linked account** setting decides who the key acts as, and only organization admins can pick a service account there. Picking one is what produces a service account key.

He asks an organization admin to open `platform.claude.com/keys/api-keys`, click **Create key**, and select the service account under **Linked account**. The admin must copy the key at once, as the Console shows it in full a single time.